Armed with a list of every Claude API cost technique, a developer of a gym membership chatbot plans to implement them all. The bot has two small tools and short conversations.

Most cost levers don't fit any given workload, so profiling where the spend goes comes first. On the worked example in Anthropic's cookbook, most levers didn't earn a place. The tool schemas were too small for tool search, the loops were too short for context editing or compaction, and there was no numeric work for code execution. The levers that came closest on cost each gave back a correct answer.

His bot looks similar. Tool search with `defer_loading` is overhead under roughly 10K schema tokens, and context editing and compaction target bulky results piling up across long loops. He profiles the bot, shortlists the levers matching its actual costs, and tests each one separately.